New high-risk sessions, found by a daily check, are the only trigger for risk detection email about flagged sessions on a self-hosted Claude Managed Agents server. Failed checks produce no message. If a restart caused the daily check to fail, expect the email to wait until the following daily check. When one was due and still didn't arrive, send a test email, then look through the server log for `refused some addresses` and `risk detection email`.